`setMcpPermissionModeOverride(serverName, mode)` in the TypeScript Agent SDK (v0.3.187 or later, streaming input mode only) resolves with `{ warning }` when Claude Code doesn't yet know an MCP server called `serverName`. The call has not failed. Claude Code keeps the override and applies it when a server with that exact name connects. The warning exists to help catch a mistyped server name.

```typescript
const q = query({ prompt: messageStream });
const result = await q.setMcpPermissionModeOverride("github", "default");
console.log(result); // { warning } if no "github" server is known yet
```